The verify-with-citations strategy comes in two forms, both aimed at hallucinations, the factually incorrect or context-inconsistent text that Claude can sometimes produce. In the first, Claude cites quotes and sources for each claim, which makes the response auditable. In the second, Claude generates the response and then verifies each claim by finding a supporting quote. Under that second form, a claim for which no quote can be found must be retracted. Neither form eliminates hallucinations entirely.